# Decision guide: setting `desktopHome` in Claude Desktop

`desktopHome` is the managed configuration key that replaces Claude Desktop's older tab keys. Whether to act depends on what your configuration relies on.

**You turn Cowork off with `coworkTabEnabled` set to `false` and leave `desktopHome` unset.** Set `desktopHome` explicitly. A breaking change in v4.4212.0 (2026-10-29) made an unset key read as `standard` at launches after 12:00 PM PT (20:00 UTC) on November 10, 2026. Unified Claude then opens with Cowork on, even where `coworkTabEnabled` is `false`. Version 4.29 did this only where Cowork was already on. Release v5.1231.0 (2026-11-10) later read the unset key as `off` where `coworkTabEnabled` is `false`, `chatTabEnabled` is not `true` and Code is on, until 12:00 PM PT on December 17, 2026.

**You rely on `chatTabEnabled` or `chatAdvancedFileAnalysisEnabled`.** Neither has any effect under `standard`. Release v4.16336.0 (2026-11-03) deprecated both, along with `coworkTabEnabled`, in favor of `desktopHome`, and dropped all three from the policy templates. That release and later ones ignore them from 12:00 PM PT on December 17, 2026, while earlier releases go on reading them. From November 17, 2026, users see an in-app warning while one is still set.

**You set `chatSessionRetentionDays` and expect it to preserve your current view.** A breaking change in v4.16336.0 ended that: at launches after 12:00 PM PT on November 10, 2026, an unset `desktopHome` reads as `standard` even with that key set. Set `coworkSessionRetentionDays` as well, because it, and not the chat key, deletes new conversations that are Cowork tasks. Administrators get a configuration warning where the two periods differ.